The `add` method on `$client->beta->sessions->resources` lets a PHP application using the Claude SDK attach an additional file to a Managed Agents session that is already open. It takes the session ID first, followed by the named arguments `type: 'file'` and `fileID:`. The return value is a resource object, and its `id` carries the `sesrsc_` prefix, as in "sesrsc_01ABC...". The method belongs to the SDK's beta namespace.

```php
$resource = $client->beta->sessions->resources->add(
    $session->id,
    type: 'file',
    fileID: $file->id,
);
echo "{$resource->id}\n"; // "sesrsc_01ABC..."
```